A browser-testing agent loops through hundreds of turns on the Messages API, resending the entire history each time. By the end of a run the requests are large, and the pause before the first word of each reply is noticeable. The developer has begun writing code to prune old turns.

Message threads target exactly this pattern. With a thread, the API keeps the conversation on the server, so each later request sends only the new messages. Long conversations and agent loops get smaller requests and a lower time to first token, meaning the delay before output begins.

The feature has been in beta since November 2, 2026, and is enabled with the beta header `message-threads-2026-08-12`. A thread expires 5 minutes after its last request. Threads are available on the Claude API, Claude Platform on AWS, Claude Models on Google Cloud (Anthropic managed) and Claude in Microsoft Foundry.